A resource that was deleted, or one that never existed, has no place in a Compliance API processing queue, and asking for it again is usually pointless. The typical sign is an error message that names the resource, delivered with the status 404 Not Found. Drop the item from the queue in that situation. Exceptions exist, since certain responses with this status have a different meaning.